**Refactor broke the build at the token-count call**

*I added token counting to our Claude API client in C# and copied the tools assignment over from the message request. Build error. Bad SDK install?*

Your install is probably fine. The two request classes declare their tools with separate union types (a union being one type that can hold several kinds of tool definition):

| Property | Union type |
|---|---|
| `MessageCreateParams.Tools` | `ToolUnion` |
| `MessageCountTokensParams.Tools` | `MessageCountTokensTool` |

A value typed for `client.Messages.Create` is therefore built on `ToolUnion`, while `client.Messages.CountTokens` expects `MessageCountTokensTool`. Supply the tool definitions for counting as `MessageCountTokensTool` values in `MessageCountTokensParams.Tools`. You don't need to hunt for every affected spot by hand, because the C# compiler flags the difference wherever it matters.